**"Reminding a quiet agent to send progress updates": how the technique works**

"Reminding a quiet agent to send progress updates" is one of Anthropic's thinking examples for Claude Platform. It addresses a tool-calling Claude agent that goes on working without reporting what it is doing. The technique has two parts, both carried out by the application. The application counts silent tool-calling steps, meaning steps in which the agent calls tools but gives no update. It then sends a turn-scoped system message that asks Claude for an update.